Ownership of a memory store in a Claude Managed Agents self-hosted session divides in two. Anthropic hosts the store itself and its version history. The working copy, which the SDK worker (`EnvironmentWorker` in Python, TypeScript or Go) downloads under `/mnt/memory/`, is yours while the session lasts. That includes file permissions and isolation between sessions sharing a filesystem. Self-hosted sessions on Claude Platform on AWS and on Claude Models on Google Cloud (Anthropic managed) can't use memory stores.